**Trying customer A's token against customer B's profile**

Take the access token of one Linked billing customer, and send a request with it that names the user profile of a different customer. The request should be rejected, because each token can bill only the customer it was issued for. A rejection here shows that the limit holds. In Claude Platform OAuth, which is in beta, the response to expect is `400 invalid_request_error`.